**Finding out which grouping rule a request broke**

Read the error message first when the Usage and Cost Analytics API rejects the way a report is grouped: the message spells out the limit that was broken, so you know what to adjust in the request. This kind of rejection arrives as a `400` error and comes from the limits on grouping by project or project tag. Those reports are a beta feature.